**Q: An old runbook tells me to drop `managed-settings.json` in `C:\ProgramData\ClaudeCode\`. I did, and nothing happened. Where should it go?**

That runbook is out of date. Claude Code doesn't read the legacy path `C:\ProgramData\ClaudeCode\managed-settings.json`. File-based managed policy belongs in the system directory for each operating system:

- **Windows**: `C:\Program Files\ClaudeCode\`
- **macOS**: `/Library/Application Support/ClaudeCode/`
- **Linux and WSL**: `/etc/claude-code/`

That directory holds `managed-settings.json`, an optional `managed-settings.d/` directory, and `managed-mcp.json` for managed MCP servers. Move your file to `C:\Program Files\ClaudeCode\managed-settings.json`, then run `/status` inside Claude Code. When the file applies, the output includes `Setting sources: Enterprise managed settings (file)`.